**Looking for RunOne in the Go SDK**

*Where's `RunOne`? I want my Go webhook handler to claim work for a Claude Managed Agents self-hosted sandbox and expected a one-shot helper.*

The Go SDK has no `RunOne` convenience. Claiming is the job of a work poller, which pulls items from your environment's queue. For a drain triggered by a webhook, call `environments.NewWorkPoller` with these options (`environmentID` and `environmentKey` are your own variables):

```go
poller := environments.NewWorkPoller(ctx, client, environments.WorkPollerOptions{
    EnvironmentID:      environmentID,
    EnvironmentKey:     environmentKey,
    BlockMs:            param.Null[int64](),
    ReclaimOlderThanMs: param.NewOpt[int64](2000),
    Drain:              true,
    AutoStop:           param.NewOpt(false),
})
```

A null `BlockMs` gives non-blocking polls, `Drain: true` stops on an empty queue, and `ReclaimOlderThanMs` re-claims items leased to a dead worker. `AutoStop` stays false because `worker.HandleItem`, which receives each claimed item, stops it. Run the drain in a goroutine off `context.Background()`.